**Troubleshooting: the Claude mobile app shows a minimum age message**

**Symptom.** You open the Claude mobile app and try to sign in to your existing Claude account, or to create a new one. A message about the minimum age requirement appears and you cannot continue. Either action can be blocked by this restriction.

**Cause.** Claude accounts are for people aged 18 and over. The message means that the app store on your device, either the App Store or the Play Store, looked at your account information and identified you as under 18.

**Where the age is kept.** Your age information is managed through your Google account or your Apple Account. That is the record to examine if the result looks wrong.

**What will not work.** Asking Anthropic to edit the age will not fix the problem. Anthropic has no access to your app store account information and is unable to change it, so it cannot correct an age that the store reports to the Claude mobile app.

**What to do.**

1. Consider whether the result is accurate. If you are under 18, you do not meet the requirement for creating or using a Claude account.
2. If you are 18 or older and believe your age was reported incorrectly, contact the appropriate support team for your device.
3. Explain to that team that your age appears to have been reported incorrectly, and ask about the age information in your Google account or Apple Account.